**The `instructions` field of `DiscoverResult`**

`instructions` is an optional string in the result of `server/discover`, the discovery RPC defined by the Model Context Protocol (MCP) proposal SEP-2575 (created 2025-06-18). It contains natural language text describing how to use the server and its features. A client can pass that text on to help an LLM understand the available tools, for example by placing it in a system prompt.

```ts
instructions?: string;
```

SEP-2575 is preserved as a historical record, and the current MCP specification is authoritative.